**What fields are in the JSON that Inference hooks sends before inference? I need to know which are nullable for my types.**

That body is the prompt frame of Inference hooks, a Claude Enterprise feature. It is a JSON object with nine fields:

- `type`: string, `"prompt"` for this event
- `request_id`: string
- `tenant_id`: string or null, an opaque organization identifier
- `actor`: object
- `source`: object
- `messages`: array, the transcript up to the current model call
- `session_id`: string or null
- `model`: string or null, the public model identifier when available
- `metadata`: object

Mark `tenant_id`, `session_id`, and `model` as nullable. Your parser should also tolerate `metadata` being absent.